A retired history teacher named Gerald bought Claude Pro on the web in spring to help research his family tree. A month later he sees the same charge again, though he did nothing to buy it, and he wonders how often this will happen.

What he received is a subscription invoice, the bill that Anthropic issues whenever a Claude Pro, Max, or Ultra plan purchased on the web renews. The timing follows the plan's term. A monthly plan produces an invoice every month, and an annual plan produces one invoice a year. No action is needed to trigger the renewal, because the subscription renews automatically until the subscriber cancels it.

Gerald is on a monthly plan, so he can expect a new invoice each month. To stop the renewals and their invoices, he has to cancel the subscription himself.